Late in a long session, Jonas watches Claude Code work through a database migration when his five-hour session limit runs out. He braces for a half-edited file, but the tool keeps going for a moment and displays this message:

```
Usage limit reached · wrapping up
```

What he is seeing is the Claude Code wrap-up allowance. When the five-hour session limit is reached while Claude Code is partway through a response, it may continue briefly to finish the current step rather than stopping in the middle of it.

The allowance is small and capped, and the usage it consumes counts toward the weekly limit. It covers only a response that was already underway, so a new message Jonas sends after hitting the limit doesn't qualify. The feature is rolling out gradually, which means some accounts may not have it yet.